**"Sandbox" shows up everywhere in Claude Managed Agents. What is it concretely, and do all my sessions share one?**

A sandbox is an isolated workspace, such as a container, where the agent runs commands and works on files. In a cloud environment, the option where Anthropic runs the sandbox for you, sessions don't share a container: each session gets its own fresh Linux container on Anthropic-managed infrastructure. That container arrives with common languages, databases, and utilities already installed. The other option in Claude Managed Agents (beta) is a self-hosted sandbox, which you run on your own infrastructure and which has whatever your worker program provides rather than the preinstalled runtimes and packages.